**I'm new to Claude Code and heard it integrates with the Chrome browser. Today's task is purely backend work. How do I start a session with the browser integration switched off?**

Add the `--no-chrome` flag to the command that starts Claude Code:

```bash
claude --no-chrome
```

This flag disables Claude Code's Chrome browser integration, and its scope is the session you start with it. It takes no value. When you want the integration off for another session, include `--no-chrome` on that launch too.